The Isometric plugin for Claude includes four protocol tools among the 13 tools on its Claude marketplace listing. Their names are `protocols_list`, `protocols_get_metadata`, `protocols_get_content`, and `protocols_analyze`. Each name starts with the prefix `protocols_`. Isometric, the platform behind the plugin, describes itself as the agentic certification platform for the industrial economy.